Dead weight, in Claude prompt-cost work, is instruction text that the model is ignoring. It shows up as a near-zero corrected engagement count: the artifacts the instruction demands barely appear in transcripts once the prompt's own mentions of the marker are subtracted. Such text triggers no actions and is nearly free while it stays cached. Deleting it will therefore not cut the app's cost.